After a week of experimenting with Anthropic's browser-use-demo quickstart, an engineering lead asks where to look for ideas on making such an agent ready for real use, and whether anything covers the whole screen as well as web pages. The demo's README answers both questions. It describes the browser demo as a deliberately minimal, containerized reference focused on browser-only (DOM) automation in Docker, meaning that it works with the structure of web pages. For production-readiness patterns, it points to the Computer Use Best Practices quickstart. That project runs a full GUI agent, combining screenshot-and-click control with a Playwright browser tool, and it runs natively on macOS. It pairs with Anthropic's computer-use best-practices guide at https://claude.com/blog/best-practices-for-computer-and-browser-use-with-claude, so the lead can read the guide alongside that quickstart's code.